A long chat thread in a Model Context Protocol (MCP) working group is converging on a design choice. Marcus, who leads the conversation, plans to pin the final message and treat the question as settled.

A pinned message does not count, because Discord is not the MCP project's decision record. Once a discussion on the MCP Contributor Discord heads toward a technical or governance decision, it must move to a GitHub Discussion. In the modelcontextprotocol/modelcontextprotocol repository, only people with write access can open one, so Marcus needs that access or someone who has it.

Every technical or governance decision is then written up either in a Discussion with the `notes` label or, for a Specification Enhancement Proposal (SEP), on the SEP's pull request. This includes a Core Maintainer outcome on a SEP.